How long a background job may take, how it divides its inputs, and what happens when one reader breaks down can all be stated in ordinary sentences. You might write that each contract gets its own agent, that a reviewing agent looks at all contracts rather than only flagged ones, that failed reviews are repeated, that an unreadable contract is reported as not covered instead of sinking the job, and that the job has one hour. In Claude Managed Agents (beta), such instructions guide how the agent's workflow run does its work. They apply to dynamic workflows, part of the `multiagent_20261001` type that Amazon Bedrock doesn't support.